**Q: Our finance lead thinks that the approval screen in Claude login doubles as consent to charge the user for AI usage. True?**

False. Signing in with Claude (in beta) covers login and nothing more. When a user approves the sign-in, your app receives a signed ID token with the identity details that they agreed to share. That approval gives your app no way to bill the user, and no way to use Claude on the user's behalf either. Having customers pay for the Claude usage in your product is the job of Linked billing. Linked billing is a separate feature, so adding the Claude sign-in option doesn't give you that capability.